To see what an existing TRES Finance rollup rule has produced, the GraphQL query must combine two filters: `type_In: ["rollup","rollup_fee"], typeId: "<rule_id>"`. The pairing matters because `type_id` holds the rule's id only on those two types and has an entirely different meaning on the others. For a sub-transaction's on-chain hash, the field is `tx.identifier`, obtained with `tx { identifier }`. The `tres-rollup-review` skill of the TRES Finance plugin for Claude Code gives both instructions as warnings about one field, which is never to be queried alone or read as the hash: `typeId`.